The office manager of a small dental practice wants to know what she will receive once March's accounts are matched up, and what she has to do herself. In Step 1 of the close-month skill in Anthropic's small-business plugin, the month-end-prep skill takes the target month and runs start to finish. It produces a reconciliation table, a list of flagged items (uncategorized transactions, suspicious duplicates and missing receipts), a P&L (profit and loss) narrative, and the close packet as an XLSX workbook plus a one-page PDF. The approval comes from month-end-prep's own Step 6 sign-off, which still holds inside the chain. The owner must triage every flagged item, or explicitly skip it, before anything downstream runs, including the cash forecast and the published packet.